**Review comments: pull request "Speed up the nightly Claude summarization job"**

**On the benchmark setup.** The timings come from sending requests one at a time, while production sends them concurrently. This job has a finish time, so the number that usually matters is how long the entire job takes on the wall clock when it runs at production's concurrency. Please rerun the benchmark that way.

**On the p99 column.** It is computed from thirty tasks. The p99 describes the slowest 1 in 100 requests and takes many tasks to measure reliably, so from a sample of a few dozen it is a hint and should be marked as one.

**On "quality unchanged".** The repository has no eval, meaning no scored test set for the summaries. With nothing to score against, the effect on quality can't be checked. The convention in the `/claude-api latency-optimize` workflow is to label such results "quality not checked", and this description should do the same.

**On the smaller model.** It may be faster and may also score lower. Once an eval exists, we can decide whether to use that workflow's "Allow a quality drop" setting. It keeps faster, lower-scoring changes in the results, lists the score and time of each beside today's, and leaves the choice of what to apply with us.

**On the rejected paid option.** The description drops it for breaking our "no extra cost" rule. That limit is about the total per task, so a paid change can qualify when savings such as fewer output tokens or a smaller model offset it. It would count only if the measured total stays within the limit and quality holds.